**A filled `subagents` list doesn't cover `workflows`**

Consider a Claude Managed Agents (beta) request that lists agents for delegation, lists none for workflows, and forbids workflows from defining their own unsaved agents. It fails with a 400 error, because the requirement of at least one listed agent applies to each setting's own `predefined_agents`, and an untouched list is empty. An update is judged on the state it leaves behind. The switch involved is `inline_agents`, found separately under `subagents` and `workflows`, on by default in each, and disabled with `{"type": "disabled"}`. It belongs to the `multiagent_20261001` type, which Amazon Bedrock doesn't support.